**Q: Quick check on the anthropics/skills docx skill: I can skip npm install for the docx package, correct? And what else does it rely on?**

Correct. The skill describes the `docx` npm package as preinstalled, and it says to install it, with `npm install docx`, only if `require('docx')` fails. That package is what the skill uses to create new Word documents.

Three other tools complete the dependency list. `pandoc` reads a document's content, as in `pandoc -t markdown file.docx`. LibreOffice (`soffice`) handles conversions, such as rendering a `.docx` to PDF or turning a legacy `.doc` into `.docx`. The last is `pdftoppm`, from Poppler, which turns the PDF's pages into images so that the output can be inspected.